**Self-test: credentials in Claude Managed Agents vaults**

These exercises cover the beta vault feature of Claude Managed Agents, in which a vault holds secrets called credentials.

**1.** An MCP server accepts either OAuth or a fixed token. Which stored form includes auto-refresh?
*Answer:* The OAuth form does. The alternative for MCP is a static bearer token.

**2.** At what point does an `environment_variable` credential take effect?
*Answer:* It takes effect at egress, when it is substituted into outbound requests.

**3.** Write the request that validates a stored MCP OAuth credential.
*Answer:* The operation is McpOauthValidate, and it targets MCP OAuth credentials specifically:

```
POST /v1/vaults/{vault_id}/credentials/{credential_id}/mcp_oauth_validate
```

**4.** A colleague says that `DELETE` on a credential's path is how it gets archived. Is that right?
*Answer:* No. Those are two operations with two requests, DeleteCredential followed here by ArchiveCredential:

```
DELETE /v1/vaults/{vault_id}/credentials/{credential_id}
POST   /v1/vaults/{vault_id}/credentials/{credential_id}/archive
```

**5.** Name the TypeScript SDK methods for the two operations in exercise 4.
*Answer:* They are `client.beta.vaults.credentials.delete` and `client.beta.vaults.credentials.archive`. Python spells them the same way. The `create`, `retrieve`, `update` and `list` methods sit in that namespace too, mirroring the six methods that manage vaults themselves under `client.beta.vaults`.

**6.** Which Go SDK methods create a vault and fetch a vault?
*Answer:* `client.Beta.Vaults.New` creates one and `client.Beta.Vaults.Get` fetches one. The remaining vault methods in Go are `Update`, `List`, `Delete` and `Archive`.